When a single resource has to be taken out of a Managed Agents session, the Claude API handles it with an HTTP DELETE request. The request goes to the resource's own path, nested under the session that holds it: `/v1/sessions/{session_id}/resources/{resource_id}`. This operation is called Delete Session Resource. It belongs to the beta API, and it answers with a confirmation object whose `type` is `"session_resource_deleted"`.